The prefixes `claude_gen_file_` and `claude_file_` decide how deletion works for a generated file in the Claude Compliance API. Both forms occur in a chat message's `generated_files` array. A file whose ID has the `claude_gen_file_...` form can't be deleted on its own, and the file endpoints (`/v1/compliance/apps/chats/files/*`) reject that form with a 400. For a file whose ID has the `claude_file_...` form, a separate documented procedure applies, the one covering content that remains after a delete.